# Design note: an undo button built on Claude Agent SDK checkpointing

**Goal.** Users of a coding tool built on the Claude Agent SDK can undo the file changes from an agent run. The tool uses file checkpointing, in which the SDK backs up files before the Write, Edit, or NotebookEdit tools change them and `rewindFiles()` (TypeScript) or `rewind_files()` (Python) restores them.

**Dependency.** The installed SDK has to offer `enableFileCheckpointing` and `rewindFiles()`. If either is absent, the version may be too old. The TypeScript package updates with `npm install @anthropic-ai/claude-agent-sdk@latest`, and the Python package with `pip install --upgrade claude-agent-sdk`.

**Options.** One shared options object feeds both the first session and the resumed session that performs the undo. Any SDK session lacking the checkpointing option fails its rewind with "File rewinding is not enabled", and being a resumed session doesn't exempt it. The same error would hit a script that runs bare `claude -p` with `--rewind-files`.

**Workspace.** The project has to sit on local storage, since remote and network files aren't tracked.

**Delegated work.** Subagent edits fall outside tracking, apart from edits by a skill with `context: fork` running in the foreground. The undo button reverts a subagent's change only if the main conversation had previously edited that same file. For the remaining files, the tool directs users to git, so runs that use subagents should happen inside a git repository.